**Where do downloads and popups go in the report my driver sends back? One list, or several?**

One list: `state_changes`. A driver for the browser toolset, which is in beta in the Python and TypeScript SDKs, fills it with what changed since the previous report from `_browser_state` (TypeScript: `browserState`). Four kinds of change belong there: opened tabs, download events, navigations that your request hook refused, and native dialogs that your driver dismissed. They don't all reach Claude the same way. Refused navigations and dismissed dialogs aren't API state changes, so the SDK turns them into text placed outside the `browser_state` block.